A product manager at a sales-call coaching company is writing a risk list and asks what the worst outcome is if misuse flags for one client pile up while everyone is busy with a launch. The company serves Claude to that client through Amazon Bedrock.

With Enterprise Frontier Safeguards (EFS), which keeps retained prompts and responses in customer-controlled storage, those flags are Safety Cases: files under `review-cases/` in the bucket that list flagged transcripts and call for a response within 7 calendar days of arrival. If an end customer's Safety Cases go unanswered and Anthropic can't reach the platform, that end customer might lose access to the models that EFS covers. To ask for access back, the platform contacts its Anthropic account team. The manager lists both conditions as risks: unanswered Cases and being unreachable.